Load tests on a ferry company's timetable bot flood the monitoring export with noise. The export covers everything apart from a short exclusion list, so a developer tries the per-workspace removal call on the load-test workspace. It does not apply to this export.

On Claude Platform on AWS, the right IAM action depends on the telemetry destination's **Workspaces** option. When the option is **Selected**, `AddTelemetryDestinationWorkspace` and `RemoveTelemetryDestinationWorkspace` change the coverage, one workspace per route call. They work only in that mode. The ferry company's destination uses an **All except** list, which is changed with `UpdateAccountTelemetryDestination` through `POST /v1/organizations/telemetry_destinations/{id}`.

That action is account-scoped and needs `Resource: "*"`. It should go only to principals trusted with telemetry from every workspace in every region, so the developer may need to ask someone who already holds it to add the exclusion.